A bootcamp instructor who writes React guidance for her students' coding agents wonders whether that material will still be needed in a few years.

Andrew Qu, Chief of Software at Vercel, hopes a lot of current skills, the packaged instructions given to agents, eventually become obsolete. Today a React best practices skill covers using useEffect correctly or refactoring a component to prevent waterfalls so it is quicker. Qu predicts that such advice will not need to be in a skill in the future, because it will be baked into the model's preferences, and the skills people write will get more complex. He calls the current ones almost primitives that will be composed into fuller experiences. His comparison is going from JavaScript and jQuery to React to Next.js: things get more advanced, and you stop worrying about the layers underneath.